A request from the Anthropic CLI (`ant`) could bypass Amazon Bedrock even though `--bedrock-region` was set, under the rules of version 2.15.0 (2026-12-01). The cause was a setting with higher priority: Google Cloud, AWS or Foundry settings, federation, a profile chosen with `--profile`, an auth token, or `ANTHROPIC_API_KEY`. Each of these won over the Bedrock region. To see which was actually in effect, a user ran `ant auth status`.